**Turn's done. Read the agent's files as strings in Node?**

*Claude Managed Agents, TypeScript SDK. I want the contents of every file it generated. Snippet, please.*

Once the turn has completed, list the files scoped to the session, skip the inputs you mounted, and download the rest:

```ts
for await (const f of client.beta.files.list({
  scope_id: session.id,
  betas: ["managed-agents-2026-04-01"],
})) {
  if (!f.downloadable) continue;
  console.log(f.filename, f.size_bytes);
  const resp = await client.beta.files.download(f.id);
  const text = await resp.text();
}
```

`scope_id` limits the list to one session and requires the beta header passed in `betas`. The outputs are the files the agent wrote to `/mnt/session/outputs/`, a directory that self-hosted sandboxes lack. Use `@anthropic-ai/sdk` 0.88.0 or newer, and retry once or twice if the list comes back empty, since indexing lags by about 1-3 seconds.